**How do I test a vault MCP credential through Google Cloud?**

*We reach Claude on Google Cloud (Anthropic managed), and I can't work out the URL for checking an MCP OAuth credential in a vault. Where does the workspace go?*

Your project and workspace both go in the URL, ahead of the `/invoke/v1/vaults/...` path. Authentication uses an access token from `gcloud` application default credentials:

```bash
curl https://claude.googleapis.com/v1/projects/$ANTHROPIC_GOOGLE_CLOUD_PROJECT/locations/global/workspaces/$ANTHROPIC_GOOGLE_CLOUD_WORKSPACE_ID/invoke/v1/vaults/$VAULT_ID/credentials/$CREDENTIAL_ID/mcp_oauth_validate \
    -X POST \
    -H 'Content-Length: 0' \
    -H 'anthropic-version: 2026-10-21' \
    -H 'anthropic-beta: managed-agents-2026-04-01' \
    -H "Authorization: Bearer $(gcloud auth application-default print-access-token)"
```

The POST has an empty body, hence `Content-Length: 0`. The `mcp_oauth_validate` endpoint is in beta, so keep the `managed-agents-2026-04-01` header alongside `anthropic-version: 2026-10-21`.